Dmitri, a backend developer at a payments firm, plans to attend his first community meeting on the Model Context Protocol (MCP) in finance. Used to corporate steering committees, he has been trying to find out which five-minute slot he should request and how long introductions last.

Meetings of the MCP Financial Services Interest Group (FSIG) do not work that way. They run on a lightweight, community-driven agenda instead of fixed time allocations. Recurring prompts may include introductions and ways to get involved, shared problems, existing approaches using MCP primitives, relevant work in Working Groups and Interest Groups, and follow-ups. These prompts are possibilities and are not guaranteed at every meeting. Dmitri has no timed slot to reserve; he can prepare a short introduction and the problem he wants to share, and raise them as the conversation allows.